Kenji administers cloud infrastructure for a logistics firm that uses Claude Platform on AWS. He needs to remove a trace feed nobody reads any more, but the command a colleague sent him targets `api.anthropic.com` with an API key, while Kenji works with AWS credentials.

On Claude Platform on AWS, the Delete a Telemetry Destination endpoint is called at a regional host with a SigV4-signed request, meaning curl signs it with his AWS keys. The request also carries a session token and a workspace ID header:

```bash
curl https://aws-external-anthropic.$AWS_REGION.api.aws/v1/organizations/telemetry_destinations/$DESTINATION_ID \
    -X DELETE \
    -H 'anthropic-version: 2026-10-21' \
    --aws-sigv4 "aws:amz:$AWS_REGION:aws-external-anthropic" \
    --user "$AWS_ACCESS_KEY_ID:$AWS_SECRET_ACCESS_KEY" \
    -H "x-amz-security-token: $AWS_SESSION_TOKEN" \
    -H "anthropic-workspace-id: $ANTHROPIC_AWS_WORKSPACE_ID"
```

`$DESTINATION_ID` is the `tdst_...` ID of the telemetry destination, the place receiving spans. Deletion is permanent and also removes its workspace list.